Missing `content` in a history listing is expected behavior and not an error. When you page through the memory versions (immutable per-change snapshots) of a Claude Managed Agents memory store, a public beta feature, the default response is metadata-only, and the most recent version comes first. Getting the text alongside each entry requires adding `view="full"` to `memory_versions.list`. In the Python SDK:

```python
versions = client.beta.memory_stores.memory_versions.list(
    store.id, memory_id=mem.id, view="full"
)
for v in versions:
    print(v.content)
```